Pre-built Agents are a monday.com offering, available in the monday Agents Store, that turn Claude plugins into specialized teammates. A legal team can run a legal plugin as an agent inside its own workflows, and finance teams can do the same with theirs. An August 2026 claude.com article counts Pre-built Agents among the four ways customers use Claude inside the monday platform.